Async tools fall outside what `BetaToolRunner` can handle. `BetaToolRunner` is the beta helper in the Claude API's Go SDK that runs the tool use loop automatically, and although it is the recommended choice for most tool use, it has no support for async tools. A Go program that uses them has to write its own loop. That loop should follow the pattern Anthropic documents specifically for async tools; the ordinary manual loop, which checks `StopReason` and returns `tool_result` blocks, is not the template to copy.